In a tutoring app, a student types a follow-up question after a long study session, and the backend gets a 400 error in place of a reply. The session still exists and is idle, having used up its spending allowance.

Claude Managed Agents (beta) rejects work-starting events while a session is at or over its session budget, the hard ceiling set at creation. A `user.message` would start new work, so it fails with a 400 whose text names the accepted settle events, those that only settle work already in progress: `user.tool_confirmation`, `user.tool_result`, `user.custom_tool_result` and `user.interrupt`.

To let the student continue, the app updates the session. It can raise `max_list_cost` to a cent or more above the reported `usage.list_cost`, or remove the budget, which is one-way. An accepted update automatically resumes the work the budget paused.